**Q: Fastest way to kill Claude Code dynamic workflows for the entire Enterprise org, not role by role?**

There are two organization-wide options. An owner can go to Organization settings > Claude Code and toggle Workflows off. Alternatively, add this setting to your managed settings in `managed-settings.json`:

```json
{
  "disableWorkflows": true
}
```

Dynamic workflows let Claude run large engineering tasks from start to finish in a single Claude Code session. They are on by default for the whole organization, and runs can last for hours and use more tokens than a typical session. If you only need to restrict one group on custom roles, leave the capability off in that group's role instead.